A trade journalist covering hourly work wants to know where one hiring-software maker says it is headed next. At the time of Anthropic's case study, Fountain, a frontline workforce management platform, was developing fully autonomous hiring agents that can reason across systems and take action on behalf of HR teams. Chief Product Officer Salim Jernite said: "We see Anthropic as a core partner in co-developing the next generation of our platform." He added: "As we continue building the agentic Frontline OS and Copilot, Claude models will power the intelligence layer behind every agent, workflow, and insight." The study says the two companies aim to move from assistance to autonomy for the world's 2.7 billion frontline workers. The journalist should report these as plans.